`name`, `networks`, `ports`, `container_name` and named volumes are the settings that `docker-compose.yaml` must not contain when a Claude Enterprise MCP tunnel takes a no-gap change. That method keeps a single Docker Compose host serving by starting a second project from the same directory before the first stops. Each item on the list is disqualifying by itself, so a file with only a `container_name` fails just as a file with all five does. Such an install deploys its change with a gap, and the host takes no new requests until open calls end and the new tunnel client connects.